A game studio's producer is choosing what to give each person on the studio's Claude Team plan. The programmers want to use Claude Code, and she assumes that means everyone who writes code needs the higher tier.

Claude Team plans come with two seat types, and Claude Code access is part of both. A Standard seat includes the base features, usage limits and Claude Code access. A Premium seat includes everything in Standard and adds higher usage limits.

The difference between the two is therefore capacity. A programmer who simply needs Claude Code can work from a Standard seat. The producer should consider Premium for someone whose work calls for higher usage limits than Standard provides, such as the lead engineer who keeps running out of room.